**`file_name` when an upload replaces a stored file (Inference hooks)**

`file_name` belongs to the `file` object of a file frame, the request that an AI security server receives for an upload under the beta file checks of Inference hooks, a Claude Enterprise feature. When an upload replaces a stored file, `file_name` is the stored file's name, and the rest of `file` (`media_type`, `size_bytes`, `sensitivity_labels`, and `content`) describes the new file. Nothing in the frame tells a replacement from a new upload.